**Claude Code's Code Review handles PR feedback. What if I need custom automation on GitHub that it doesn't cover?**

Run Claude in your own GitHub Actions workflows. That is the option for custom automation beyond Code Review.

Code Review, available on Team and Enterprise plans unless zero data retention is enabled, has a defined job: it analyzes pull requests and posts findings as inline comments, without approving or blocking the PR. If you only want to change what gets flagged, you can guide it with `CLAUDE.md` files or a `REVIEW.md` file at the repository root. When the task itself goes beyond that review, GitHub Actions lets your team run Claude in workflows of its own.